**Only Cowork and Claude Code, and only 30 days**

In some organizations, Anthropic's Compliance API applies two limits together. Its capture covers Cowork and Claude Code local sessions only, local sessions being those that run on users' machines, and the resulting transcripts are stored for 30 days rather than the usual default of 6 years. These limits apply when the organization has enabled the data handling arrangement called HIPAA readiness.